**Q: I've used Claude Code for a while and figured the Claude Agent SDK would read my project's output styles and slash commands just because `cwd` points at the project. Does it?**

Not according to the Claude Cookbook's chief of staff agent notebook, published September 12, 2025. It stated that the Claude Agent SDK does not load filesystem-based settings, such as output styles and slash commands, unless `setting_sources` in `ClaudeAgentOptions` includes `"project"`. Its authors identified the requirement while debugging and noted that it applies to all filesystem-based settings, and not only to output styles.

In Python, add the option next to `cwd`:

```python
options = ClaudeAgentOptions(
    model="claude-opus-5-5",
    cwd="chief_of_staff_agent",
    setting_sources=["project"],
)
```